**Is the option always called `betas`?**

*I maintain internal examples in several languages and was about to write "set `betas`" for all of the Claude SDKs' Files calls.*

Only four of the eight SDKs spell it that way. For a Files API feature that's in beta, you call the beta namespace and pass the feature's beta as follows:

| SDK | Beta namespace | Betas go in |
| --- | --- | --- |
| Python, TypeScript, Ruby | `client.beta.files` | `betas` |
| PHP | `$client->beta->files` | `betas` |
| C#, Go | `client.Beta.Files` | `Betas` |
| Java | `client.beta().files()` | `.addBeta()` |
| Rust | `client.beta().files()` | `.add_beta()` |

C# and Go capitalize the name, while Java and Rust use a method instead. In PHP, the beta classes are in `Anthropic\Beta`.